Some files are longer than a developer wants to hand to Claude in full. The Claude API's text editor tool has an optional setting for this case, which controls how viewed content is truncated, provided that the tool version is `text_editor_20250728` or later. Earlier versions are not compatible with it. In the Anthropic Python SDK, the tool definition looks like this:

```python
{
    "type": "text_editor_20250728",
    "name": "str_replace_based_edit_tool",
    "max_characters": 10000,
}
```

The setting is the `max_characters` parameter.